**Q: My understanding is that the Tella connector is purely an editing tool, so sorting out my messy video library is beyond it. True?**

That's mistaken. Library organization is one of the key features in the Tella connector's Claude marketplace listing. The connector brings your entire Tella video library into Claude, and from there you can ask Claude to search your videos and to manage playlists, tags, chapters and thumbnails.

The connector's tool list reflects this. It includes `create_playlist`, `add_video_to_playlist`, `create_tag` and `add_video_tag`, among others. You make these requests in plain language, just as you would ask Claude to trim a clip.